Putting `api.anthropic.com` into a bundle can produce authentication failures behind the self-hosted Agent Proxy for Claude Code. It can happen when a bundle has a credential for that host, or when a bundle lists it among its allowed domains and the runner registers directly. Taking the host out of your bundles' credentials and allowed domains resolves this cause. In the proxy's log, the sign is a run of `agent_proxy_forward_complete` lines whose `http_status` is 401.